Keeping the prompt cache intact while moving Claude Fable 5.2 to a different effort level depends on how the change is made. Setting a different top-level `effort` value on the following request can invalidate cached messages, so it serves as the fallback for platforms that lack the alternative. The cache-preserving route is per-message effort, which is in beta and uses the header `mid-conversation-output-config-2026-07-01`. A level chosen that way persists for later turns until a further change overrides it.